**I need to change my agent's prompt in Claude Managed Agents. Do I have to make a new agent and swap IDs? And what happens to sessions in progress?**

Don't create a new one. Update the existing agent with `POST /v1/agents/{id}`. In Managed Agents (beta), an agent is a versioned config, and an update that changes it bumps the version.

Sessions that are already running keep the version they were pinned to at creation, so your prompt change does not affect them. New sessions get the latest version, unless they pin a specific one by setting the `agent` field to `{type: "agent", id, version}`.

One exception applies to how you make the change. If the agent is managed with the `ant apply` CLI command, edit its file and re-run `ant apply` instead of calling the endpoint.